Halfway through booking a meeting room, a developer's tool discovers it needs to know which floor the user prefers. His service runs as several identical copies, and he assumes that asking this question means adding a database they all share, or pinning each user to one copy.

Multi Round-Trip Requests, specified in the Model Context Protocol (MCP) proposal SEP-2322 (created 2026-02-03, status Final), addresses this case. It defines a simple way to handle a server-initiated request inside a client-initiated request. His question is an elicitation request, meaning the server asks the client for more information, and it happens during a tool call. The design requires neither a storage layer shared across server instances nor statefulness in load balancing. Because SEP-2322 is a historical record, he should implement from the current MCP specification and its changelog.